**Q: I've been through Meko's memory, conversation and datapack tools. I believe a few others fall outside those groups, including one with tokens in the name. Correct?**

Correct. The Meko plugin in the Claude marketplace lists four tools outside those three groups:

- `artifact_get`
- `artifact_put`
- `knowledgebase_search`
- `track_token_usage`

The one you are thinking of is `track_token_usage`. Two of the four share the `artifact_` prefix, and `knowledgebase_search` is the only tool whose name refers to the knowledge base, the hosted store into which Meko users upload documents. With eight memory tools, six conversation tools and five datapack tools, these four bring Meko's list to 23.